**Which beta header turns on mid-conversation system messages?**

*I want to send a system message partway through a conversation with Claude Opus 4.8 on Amazon Bedrock. I figured it's a beta feature, but I can't find the header.*

There is no header to find, because none is required. Anthropic's July 15, 2026 availability update, which corrected earlier notes, lists mid-conversation system messages for three models: Claude Fable 5, Claude Mythos 5, and Claude Opus 4.8. It lists three platforms as well: the Claude API, Claude in Amazon Bedrock, and Claude Models on Google Cloud (Google managed). Claude Opus 4.8 on Claude in Amazon Bedrock falls within that list, so you can use the feature there without a beta header.